**Why a project's `env` entry may not take effect in Claude Code**

A variable in a project's `.claude/settings.json` or `.claude/settings.local.json` can fail to apply for two reasons. It may be one that project and local settings aren't allowed to set, such as `CLAUDE_CONFIG_DIR` or an OpenTelemetry exporter variable, although particular OpenTelemetry off values are still honored. Or the organization's managed settings may define the same name, and a managed entry outranks user and project entries because `env` values across files follow Claude Code's settings precedence.